**Q: Account-wide or narrow exception in our AWS organization policy for the EFS bucket? I lean narrow and figure Test setup will tell me if I missed something.**

It won't tell you everything. For Enterprise Frontier Safeguards (EFS, in beta) customer-owned storage on Amazon S3, a narrow exception has to allow `sts:AssumeRole` and `sts:SetSourceIdentity` from Anthropic's IAM roles whose names start with `anthropic-storage-broker-` or `anthropic-review-broker-`. That should be enough, but Anthropic has seen **Test setup**, the Claude Console check of your setup, pass only with the account-wide exception. The test also never tries the `review` role, so a pass doesn't show that your exception covers `anthropic-review-broker-`. If you go narrow, check that both prefixes are in the exception.